Editing one block in the Instructions field of Claude for Outlook can cause text that was being withheld to go out with chat requests. The block is a single line enclosed by two marker lines, and the Claude for M365 add-in relies on that form to recognize and omit it while learning draft preferences is off. After edits to those lines, recognition may fail, and the text is sent like any other instruction. The enclosed line is the draft preferences summary.